**Access data, project details, and folders left out of a Claude Desktop export**

A Claude Desktop export zip file for Claude for Government leaves out several kinds of data, such as:

- **Access**: sign-ins and their tokens, connectors, and tool permissions such as **Always allow**.
- **Project details**: a project's description, its links, and hidden files such as `.env`.
- **Other folders**: folders you added to a project or task. Only their paths go in the file.